**I spend hours digging through long planning PDFs for a single passage I can cite. Can Claude search Maryland's local plans for me through Maryland Community Compass?**

It can. The Community Plans feature of Maryland Community Compass holds more than 150 published plans, including comprehensive plans, small-area plans, and neighborhood plans. You can search inside any one of them with a question like "what does Baltimore City's comprehensive plan say about affordable housing?" and the feature provides citation-ready PDF URLs. The tools on the platform's MCP server that serve this feature include `list_community_plans`, `read_community_plan`, and `search_community_plan_text`, and Claude can call them once the platform has been added.